**Tracking what a supplier left out of a bid**

When bids come back, gaps have to be recorded so that the supplier can be asked for them by name in a restatement request. In Claude for Manufacturing's supplier-quote-request skill, omitted items go into `fields_missing`. They are identified as each bid is read into a shared contract whose fields match the mandated bid structure one for one, the file `shared/contracts/supplier-bid.md`. After describing this step, the bid-comparability reference points on to `bid-comparison.md`.